From 6 hours down to 30 minutes, at 99% accuracy: these are the numbers that Anthropic's customer case study gives for one loan operations task at MVB Bank after the bank applied Claude to it. Human review was not removed to reach the shorter time. The half hour counts the step in which an MVB employee reviews the outcome.